The Working Session is the recurring meeting of the Skills Over MCP Working Group, the Model Context Protocol (MCP) group that defines how agent skills (structured instructions for agent workflows) are discovered, distributed and consumed through MCP. It takes place weekly on Tuesdays and runs for 60 minutes. The time goes to technical discussion, pattern evaluation and proposal review, and the session is open to all participants.